# Code review: a CI job for the Anthropic Terraform provider

The job under review applies a configuration built on the Anthropic Terraform provider. It passes a vault credential's secret through a variable to a write-only argument (one whose name ends in `_wo`), and it uploads its saved plan as an ordinary build artifact.

```hcl
variable "vault_secret" {}
```

```bash
TF_LOG_PROVIDER=DEBUG terraform apply 2> provider.log
git add terraform.tfstate provider.log
```

**Comment 1: the variable.** A saved plan records the value of any non-ephemeral variable, so this secret would end up in the plan. Variables that supply write-only arguments should read:

```hcl
variable "vault_secret" {
  ephemeral = true
}
```

**Comment 2: the state file.** Remove `terraform.tfstate` from the `git add` line, since `.tfstate` files must never be committed. Move state to a remote backend that has locking and is encrypted, versioned, access-logged and access-controlled, and let only the applying pipeline read it. HCP Terraform, GCS with a customer-managed key, and S3 with a KMS key plus least-privilege IAM are examples.

**Comment 3: the plan artifact.** Treat saved plans as secrets, along with all state or plan artifacts kept in CI. An ordinary artifact upload doesn't do that.

**Comment 4: the log.** `TF_LOG_PROVIDER=DEBUG` makes the provider write out each request and response. Its redaction covers the provider's credentials and every field the schema flags as sensitive. It doesn't guarantee a clean file, because error messages or other fields can hold a secret. Adding `provider.log` to the repository automatically skips the check that should come before sharing it.